Adspirer Search Ads appears in the Claude marketplace as a plugin filed under three categories: Marketing, APIs and Websites. Its developer tier is shown as "Verified". The marketplace explains that label this way: "Verified plugins come from developers whose identity Anthropic has verified." The developer in this case is Adspirer, which built the plugin for running Google Ads and Microsoft Advertising search campaigns from Claude.